# Conditional assignment and silent misconfiguration in a Makefile

A Makefile's `?=` operator is a conditional assignment: it sets a variable only if that variable has no definition yet. LEARNINGS.md in Anthropic's riv2025-long-horizon-coding-agent-demo repository, an archived project built for the AWS re:Invent 2025 demo, records two ways this operator produced wrong values without any error.

The first occurs when the default is used. The Makefile held defaults tied to the original deployment, shown here with placeholders:

```makefile
AGENT_RUNTIME_ID ?= <ORIGINAL_RUNTIME_ID>
EXECUTION_ROLE_ARN ?= arn:aws:iam::<ORIGINAL_ACCOUNT_ID>:role/claude-code-agentcore-role
VPC_ID ?= <ORIGINAL_VPC_ID>
GITHUB_REPO ?= <ORIGINAL_OWNER>/<ORIGINAL_REPO>
```

A new deployer who forgot to override these four variables silently inherited the original runtime, role, VPC and repository.

The second occurs when the default is skipped. Variables exported in the shell count as defined, so `export AWS_REGION=<WRONG_REGION>` wins over `AWS_REGION ?= <TARGET_REGION>` and all commands go to the wrong region. Because the Makefile also had `export AWS_REGION` at the top, the possibly wrong value was re-exported into every subprocess. LEARNINGS.md calls the result a "sticky" leak and says it is extremely hard to diagnose.

For the account-specific defaults, the recommended remedy is to make `make` fail loudly. Each default is removed and replaced with an empty string or a sentinel, meaning a marker value such as `REQUIRED_OVERRIDE`. A new `check-config` target validates all required variables before the sensitive targets `launch`, `update-runtime-env` and `reset` run. The example pattern given is:

```makefile
AGENT_RUNTIME_ID ?= $(error Set AGENT_RUNTIME_ID in your environment or Makefile.local)
```